Protecting stored conversations at rest on a device that runs Claude Desktop on third-party (3P) is the job of full-disk encryption, for example BitLocker or FileVault. The app itself applies no encryption to conversations or settings, and in the locally applied configuration the API keys are the only part it encrypts. Windows and Linux devices depend on disk encryption for more, because there the app also leaves plugin server sign-ins and the secret plugin settings entered in **Code** unencrypted.